**Q: When Anthropic first rolled out message batches, which model was cheapest to run that way, and what did it cost?**

Claude 3 Haiku had the lowest batch prices of the three models supported at launch. Anthropic's October 8, 2024 announcement of the Message Batches API, which processes queries asynchronously at half the price of standard calls, listed Claude 3 Haiku at $0.125 per million input tokens and $0.625 per million output tokens. Anthropic called Claude 3 Haiku its "fastest, most cost-effective model" and listed a 200K context window for it, the same size it gave for Claude 3.5 Sonnet and Claude 3 Opus.